A veterinary clinic network is planning long-term notes for its appointment agent. The agent will save feeding quirks for each pet owner, general breed knowledge, and details of a clinic renovation that affects room availability. The developer wonders how much one container of notes can hold.

In Claude Managed Agents, that container is a memory store (beta), which carries information across sessions. One store tops out at 10,000 memories, and the count is kept separately for every store. Piling all three kinds of notes into one general-purpose store means they all draw on the same 10,000. The recommended layout uses smaller purpose-built stores: one for each user (each pet owner), one for shared domain knowledge (breeds), and one for project-specific context (the renovation). Each gets its own 10,000-memory allowance, which lowers the chance that any single store fills up.